**Q: Checking my understanding: to set an enum custom field on an Asana task I send the option's identifier, and `null` clears the field?**

Both points are correct. The asana-api skill in Anthropic's claude-tag-plugins repository describes setting custom field values with an ordinary task update, `PUT /tasks/{gid}`, where `data.custom_fields` is `{"{field_gid}": value}`. A `gid` is Asana's string identifier for an object. The value is a string or number, an enum option's `gid`, or `null` to clear it.

```json
{"data": {"custom_fields": {"FIELD_GID": "ENUM_OPTION_GID"}}}
```

To find the option you need, call `GET /custom_fields/{custom_field_gid}`, which returns the field including its `enum_options`.